**Stage 6: Maintain (AI-native SDLC playbook)**

Stage 6: Maintain is the stage of Claude Academy's AI-native SDLC playbook in which Claude runs headless and autonomously to close the loop. Every earlier stage needs a person to start it. In Stage 6, a monitoring agent could respond to a new bug ticket by creating an `intent.md` (the written statement of a problem and its proposed outcome) that flows through requirements, plan, build, test and review. Between stages sits an independent confidence gate, either a deterministic check or an adversarial reviewing agent, which decides whether the previous stage's output continues or is escalated to a human.